The screening service at a film post-production house writes a line such as "denied, 14:02" to its console and keeps nothing else. When a producer asks a week later why one of her Claude requests was stopped, the developer has only a rough time to search by.

That service is an Inference hooks AI security server: the HTTPS endpoint that Anthropic calls for an allow or deny verdict on each governed request, in Claude Enterprise organizations only. A production server should store each verdict it returns along with that verdict's `reference_id`.

Anthropic records every denial in the Activity Feed as an `inference_hooks_request_denied` activity carrying the `reference_id` the server returned. The value helps only if your own system kept a copy. Save the verdict and its `reference_id` in one record, keyed on the `webhook-id` header, and a denial can later be matched to that record directly.